Tabs, buttons, and text fields can be added to Claude Code, placed in a pane beside the transcript or in a band above the prompt. Parts that Claude Code already draws, like the spinner or the row for a tool call, can be restyled or swapped for something else. Both kinds of interface change come from a mod: a plugin whose JavaScript or TypeScript handlers run inside Claude Code when events happen.